**The point at which a list of strict tool calls is cut**

One strict tool call that fails to match its schema sets a dividing line in a Claude API response: calls ahead of it can survive, and it disappears along with its successors. A streaming client may see the block for that call stay open. The Python and TypeScript stream helpers can also hand back a final message ending in a `tool_use` block with partial `input`. Discard the whole response, leftover calls included, when models later than Claude 5.5 report `schema_enforcement_failed`.